A backend engineer at a workshop wonders how an agent running in someone else's cloud can control a game character on his laptop. In Agent Battle, the Claude Managed Agents workshop in Anthropic's anthropics/cwc-workshops repository, an event server with a single URL sits between the two.

His Minecraft bot dials outbound over WebSocket to the server's `/relay/ws` endpoint. Each player has a Managed Agent in Anthropic's cloud, and that agent reaches the bot over MCP at `/p/<key>/mcp` on the same server. The agent's path to the bot therefore runs through the connection that the bot opened.

Three more paths live on the event server. `/api` serves the leaderboard, `/` serves the cast view that goes on the projector, and `/admin` is the host's panel.